Setting storage once for the whole AWS account would save time, reasons a developer at a radio-ad scriptwriting service that offers Claude to broadcasters through Amazon Bedrock. She looks for an account-wide place to enter a bucket.

With Enterprise Frontier Safeguards (EFS), which holds retained prompts and responses in customer-controlled storage, the bucket and KMS key are saved on each end customer's Bedrock project, not on the platform's account. The command needs three values: the key's ARN, the bucket's ARN, and the ID of the account that owns the bucket, passed as `s3BucketOwner`.

```bash
aws bedrock put-project-data-retention-storage \
  --project-identifier "$PROJECT_ID" \
  --model-provider anthropic \
  --storage-destination customer_managed \
  --storage-configuration "kmsKeyArn=arn:aws:kms:us-east-1:111122223333:key/1234abcd-12ab-34cd-56ef-1234567890ab,s3BucketArn=arn:aws:s3:::amzn-s3-demo-bucket,s3BucketOwner=111122223333" \
  --region us-east-1
```

She runs it once per broadcaster, with that broadcaster's project ID in `PROJECT_ID`.